Priya works at a software vendor whose remote Model Context Protocol (MCP) server is listed in the MCP Registry. She has been retyping the endpoint details into the listing by hand, and her product team also wants to ship a small setup hint alongside the server's public description.

SEP-2127 (created 2026-01-21) covers both needs through MCP Server Cards, static metadata documents describing remote MCP servers. First, a Registry entry can reference or embed a card's remote information, so the listing can draw on the card. Second, vendors that need to attach installation hints directly to a card can put them in namespaced `_meta`, the card's optional area for non-standard metadata.

Priya uses `_meta` because the Server Card extension defines no package-installation types. Full descriptions of locally installable packages and their runtime configuration remain the job of the Registry's `server.json`.